When a FHIR R4 API has to report that something like `Patient/999` does not exist, the `fhir-developer` skill's example describes the failure as an entry in an `issue` array:

```json
"issue": [{
  "severity": "error",
  "code": "not-found",
  "diagnostics": "Patient/999 not found"
}]
```

The entry says how serious the problem is in `severity`, classifies it in `code` and explains it in `diagnostics`. The enclosing resource is OperationOutcome, which the skill in Anthropic's Claude for Healthcare plugin designates for every error response in its resource examples reference.